**Q: What does Step 3 of the clinical-trial-protocol skill actually produce?**

Step 3, titled "Clinical Protocol Intervention Details," generates Sections 6-7 of a clinical study protocol, which are the sections specific to the device or drug under study. It is one subskill of the clinical-trial-protocol skill, a Claude Code skill in Anthropic's anthropics/healthcare GitHub repository. The content it adds to the protocol foundation covers how the intervention is administered, dose modifications where they apply, preparation and handling, randomization and blinding, compliance monitoring, and procedures for discontinuation. The skill's own disclaimer says its protocols are preliminary and do not constitute official FDA or IRB determination or approval.